Dozens of timed agent jobs produce irrigation reports for a farm-equipment cooperative. Its Kubernetes operator has restored a backup of self-hosted Claude Managed Agents from release 0.20.0 or later and wants all the jobs held still, along with a record of which ones were touched.

One SQL statement does both for these jobs, called scheduled deployments. The operator connects to `<database>` as `<role>`, the database and role named in the server's connection string, and runs:

```sql
UPDATE deployments SET paused = TRUE, next_run_at = NULL
  WHERE archived_at IS NULL AND NOT paused RETURNING id;
```

The `WHERE` clause selects every deployment that is neither archived nor already paused, and `RETURNING id` prints the IDs that the statement paused. That output should be saved. The statement belongs before server startup, because the backup can hold work that restarts as soon as a server does, on the schedules the backup recorded.